**Q: We provision machines with scripts and would rather just drop a config file on disk. Does Claude Code support that for org policy, and does it all have to live in one file?**

Claude Code supports a file-based route. Place a file named `managed-settings.json` at the platform's system path, and Claude Code can read it as managed settings, the policy that governs things like which plugins are installed and allowed.

One file isn't required. A drop-in directory named `managed-settings.d/` sits beside `managed-settings.json`, and you can add further files there, which is how a file-based policy gets split across teams.

By default Claude Code reads most keys from one managed source chosen by rank, and the file ranks last, behind server-managed settings and MDM policies.